**Q: I've read the Workload Authorization Grant draft. Can I build our Claude Tag token verifier straight from it?**

Treat the draft as background. The identity token that Claude Tag presents through Federated agent access is based on the Workload Authorization Grant draft specification (draft-carleton-workload-authz-grant, at `https://datatracker.ietf.org/doc/draft-carleton-workload-authz-grant/`), but the two can differ. Where they do, configure your verifier from Claude Tag's identity token reference, which lists the issuer, signing keys, claims, lifetime, and subject format that Claude Tag actually uses. Whatever else you take from the draft, always check the token's subject (the `sub` claim), because a single issuer serves every Claude Tag organization.